An explorable chart, rather than a fixed picture, is what appears when Claude shows Sisense data in a chat. The engine behind regular Sisense dashboards also produces these in-conversation charts and dashboards, which makes them live visualizations a user can investigate. They are delivered through Sisense MCP, the connector for Sisense listed in the Claude marketplace.